The display name that Microsoft Purview shows for a sensitivity label may not match the name the Compliance API returns for an uploaded file. To get the display names, list your organization's labels in Microsoft Purview and match each one to the GUID in `label_id`. The name from the Compliance API is the one stored in the file, returned in beta for Claude Enterprise organizations on entries of `purview_sensitivity_labels` as `label_name`.